After signing up for the Claude API to prototype a birdwatching journal that writes up field notes, a hobbyist searches the Claude Console for a starter balance or a button that begins a trial. Neither turns up, and he wonders whether his signup went wrong.

Nothing went wrong. New Claude API accounts come without free credits, and the API offers no free tier and no trial that a developer can start alone. He has three ways forward. He can purchase credits on the Billing page of the Claude Console (`platform.claude.com/spending/billing`), with $5 USD as the smallest purchase. If he has a Claude Max, Ultra, or Team plan, he can claim the monthly API credits that come with it. The third route, contacting sales about a trial, is meant for evaluating the API for enterprise use.